**Our handler treats everything except `"tool_use"` as "done". Now users get half-finished answers when `code_execution` is on. What did we miss?**

Check for `stop_reason: "pause_turn"`. Server-executed tools in the Claude API run in a loop on Anthropic's infrastructure, and that loop has an iteration limit. If Claude is still iterating when it reaches the cap, the response comes back with `"pause_turn"` instead of `"end_turn"`, which signals that the work isn't complete.

To continue, re-send the conversation with the paused response included in it. The model then picks up where it left off. Your handler therefore needs its own branch for `"pause_turn"` that makes this follow-up request and does not present the paused content as the final answer.